**Searching for "Claude threads" gives me two sets of results that don't seem to agree. Is one of them out of date?**

They describe two separate Claude Platform features that share a word. Message threads are a beta that exists only on the Messages API: you add a `thread` field to `POST /v1/messages`, and the server keeps the conversation briefly so that later requests send only new messages. There is no API to list, read or delete one. Session threads live inside a Managed Agents session and are a different feature with endpoints of their own. Check which product a page is about before applying it: `previous_message_id` or the `message-threads-2026-08-12` header points to message threads.